**A public score that private code may not match**

Picking a model for an internal bug-fixing bot, an engineer at a logistics company notices that it solves fewer of his tickets than a published coding score led him to expect. His repository is private, while the benchmark tasks are openly available.

One caveat in Anthropic's cost and intelligence guide for Claude Platform is relevant here. Many of its benchmarks are public, so models might have seen their tasks in training. That exposure can raise scores and change costs, and by different amounts for different models and settings. On SWE-bench Pro, a public software engineering benchmark, a model judge found strong signs of recall on some problems.

Because the effect varies, subtracting one fixed amount from every score would not correct it. He should run the candidate models and settings on his own tickets and compare cost per solved task.